How many test requests are enough? The developer of a parking-permit application checker on the Claude API has 22 saved requests. A cheaper setting passed 21 in a single run, the current one passed 20, and a colleague wants to send it straight to production.

Two bars apply. For deciding whether to keep or revert one cost lever, a frozen set of about 20-30 real requests is acceptable, provided trials are repeated until the result clears the noise. The final production cutover is held to the published bar: around fifty cases, with at least five trials per configuration.

The 22 requests therefore suit the per-lever decision, but 21 versus 20 is a one-case swing, which is never grounds to keep or to revert. The developer repeats both configurations within the approved budget, then grows the set to around fifty cases before cutover.